**Decision guide: which audio callback or call to use in the Zoom Windows Meeting SDK**

The choices below come from the audio example in the Zoom plugin's Windows Meeting SDK architecture guide. Callbacks belong to the listener interface `IMeetingAudioCtrlEvent`, and `audioCtrl` is a pointer to the `IMeetingAudioController`.

*To learn whose audio status changed,* override `onUserAudioStatusChange`. It receives an `IList<IUserAudioStatus*>*`. The example exits early on a null pointer, then iterates with `GetCount()` and `GetItem(i)`. Each item reports its user through `GetUserId()` and its `AudioStatus` through `GetStatus()`.

*To count who is speaking,* override `onUserActiveAudioChange`. Here the list is an `IList<unsigned int>*` of active audio users. After checking it for null, the example reports `GetCount()` as the number of active speakers.

*When the host asks the user to unmute,* `onHostRequestStartAudio` is the callback, and it hands over an `IRequestStartAudioHandler*`. Whether to accept or ignore depends on the app's own logic. The example confirms that the handler exists and accepts:

```cpp
if (handler) {
    handler->Accept();  // or handler->Ignore()
}
```

*To silence the local user,* the guide calls `audioCtrl->MuteAudio(0, true)`, passing either 0 or the user's own ID. `audioCtrl->UnMuteAudio(0)` reverses it.

*To silence the whole meeting,* the guide calls `audioCtrl->MuteAudio(0, false)`. It marks this as a host-only action in which user ID 0 means all participants, and the `false` argument means they may not unmute themselves. In the guide's code, both mute calls pass 0 as the user ID, and only the second argument differs between them.